The `jti` claim makes an identity token single-use by default in Workload Identity Federation, where a workload exchanges a JWT from its identity provider for a short-lived Claude API access token. Every exchange has to present a JWT that was never exchanged before. A repeat is rejected, and the Claude Console's authentication history page (`platform.claude.com/keys/workload-identity?tab=history`) lists the reason as `jti_reused`.